Sofia, a QA engineer, never labels her Claude Code conversations, yet they carry tidy summaries. Her teammate's terminal sessions have none, and she wants to know where hers come from.

Claude Code generates a title for any session left unnamed. The title is a short summary of the first prompt, written by a background request to the small/fast model, normally a Haiku-class model. It works as a resume handle, so Sofia can pass it to `claude --resume` or `/resume` like a name she set herself.

There are two exceptions. A `claude -p` run started directly from a shell or script doesn't get a generated title. Setting `CLAUDE_CODE_DISABLE_TERMINAL_TITLE` to `1` stops terminal and Agent SDK sessions from getting one, so her teammate should check whether that variable is set.